A person who steps away from a 200K+ token conversation in VS Code or in Claude Desktop's Code tab may come back after the prompt cache has expired. Starting with Claude Code 2.1.314 on October 30, 2026, such a conversation was summarized during the idle time, and the next message drew on that summary when the cache had lapsed. The release extended the same behavior to subscribers who turned telemetry off. On Bedrock, Vertex, Foundry and LLM gateways it applied on the condition that the one-hour prompt cache is on. This behavior is named idle compaction.